Before training a sales team on a new Claude integration, an enablement lead named Hannah wants to know what it can call, starting with looking up people and businesses and filling in their details.

The ZoomInfo connector for Claude has 21 tools. Five of them handle search and enrichment for contacts and companies, where enrichment means adding data points to a record:

```
search_contacts
enrich_contact
search_companies
enrich_company
enrich_company_signals
```

The names fall into pairs. Contacts have `search_contacts` and `enrich_contact`, and companies have `search_companies` and `enrich_company`. Companies also have a second enrichment tool, `enrich_company_signals`. A detail for Hannah's notes is that the search tools use plurals while the enrichment tools use the singular `contact` and `company`. The other 16 tools cover areas such as research, recommendations, audiences and news.